**Asking Claude for M365 to refresh or re-read a file**

A refresh or re-read request is a troubleshooting step for cross-app mode in the Claude for M365 add-ins, the feature that lets Claude read from one Microsoft 365 app and change another. It is useful when edits aren't showing in the target file. After Claude has finished its current action and you have checked the file, you may need to ask Claude to refresh or re-read it. Cross-app mode requires a paid plan and a direct Claude account sign-in.